`created_at.gte`, the earliest `created_at` to read, needs special values in two cases of the daily Security posture re-read from the Compliance API Activity Feed. If more than a day has passed since the latest recorded start of a completed daily re-read, set it to 15 days before that start. If no start is recorded, set it as far back as you need; the feed keeps activities for 6 years.